**I'd love a dashboard for managing our Claude apps gateway: capping what people spend, editing model lists, all of it. Does one exist?**

Partly. The Claude apps gateway, which routes Claude Code through your organization's model provider, supports spend limits per user and per group, and its admin UI covers those limits only. To manage them there, you must belong to a group listed in `admin.admin_groups` and use Claude Desktop 4.23118.0 or later, connected to the gateway.

Everything else, including which models each group can use, is configured in the gateway's YAML file, `gateway.yaml`. Changing that configuration means editing the file and redeploying the gateway.